Creating store screenshots, updating them for a feature release and redesigning them from a reference are among the uses given for one skill in the AppScreens plugin for Claude. That skill is called `appscreens`. What comes out is a set of App Store and Google Play screenshots that remain editable, and what goes in can be an existing project, a repository brief or real captures of the app.